**Authenticated endpoints do not stop cache sharing in MCP**

A server author might assume that anything returned from an authenticated endpoint stays with the caller who authenticated. In the Model Context Protocol (MCP), version 2026-07-28, that assumption fails for responses declared free of user-specific data and safe to share. Such responses can be passed between different callers regardless of the authentication on the endpoint, and servers MUST be aware of that. The declaration in question is the value `"public"` in the result's `cacheScope` field; the alternative value, `"private"`, forbids sharing across authorization contexts.